Once a first workspace exists in the AWS Console, connecting Terraform to Claude Platform on AWS is a matter of copying values. Take the workspace's ID, such as `wrkspc_01AbCdEf23GhIj`, for `workspace_id`. Take the AWS region of that same workspace for `aws_region`, and your AWS account's ID for `aws_account_id`. The fourth line, `platform = "aws"`, selects the platform. The Anthropic Terraform provider treats all four as required, so no line is optional.